**Zoom Video SDK, web. CORS error when the page calls my signature endpoint. Why?**

Two situations produce it, according to the Video SDK web reference in the partner-built Zoom plugin (anthropics/knowledge-work-plugins). Either your frontend is served over HTTPS and is calling a backend on HTTP, or the backend is on a different origin from the frontend. The signature endpoint is the backend route your page calls for the `signature` that it passes to `client.join(topic, signature, userName, password)`.

Check which URL the error names. The same reference treats CORS (cross-origin) errors to `log-external-gateway.zoom.us` as a separate, harmless case: COOP/COEP headers are blocking telemetry requests, and SDK functionality isn't affected.